A guided alternative to manual setup exists for the NVIDIA OpenShell demo of Claude Managed Agents in anthropics/claude-quickstarts. Running `claude "help me set up and run this self-hosted sandbox demo"` in the demo's directory has Claude Code lead the user through ten steps. The first is a host check, the last is a policy for the user's own agent, and expected output accompanies every one. Those steps, plus a table pointing to OpenShell's documentation for each policy field, come from `setup-skill.md`.